Some QuickDesign tools may need a paid plan or a particular scope, and an account without that entitlement is refused. QuickDesign's skill documentation says this works the same way in the CLI as it does over the MCP connector that claude.ai uses. When a tool call through the connector is blocked for this likely reason, the symptom listed in its troubleshooting table is `403 forbidden`.